The `root-cause-capa` skill in the Claude for Manufacturing plugin rates the absence of Limble, or of any live CMMS (maintenance management system) connector, as minor. Maintenance history arrives in the scheduled export through the `data-consolidate` skill, and the maintenance-correlation check runs on it unchanged. What differs is freshness. Claude is told to name maintenance explicitly as an export-sourced input in the evidence appendix, because a repair logged after the last export will not be on the timeline at all.